**Encrypting a Claude API Workspace's stored data with your own key**

An organization with customer-managed encryption keys (CMEK) enabled can have a Workspace's stored data encrypted with a key it manages. The first step is to create a key configuration through the External Keys API. The attachment is permanent: the Workspace can neither drop the key nor swap it for another later. The configuration's ID is passed as `external_key_id` in the beta Create Workspace request, `POST /v1/organizations/workspaces`.

```json
{
  "external_key_id": "<ID from the External Keys API>",
  "name": "Data pipeline"
}
```